Four skills divide up the work in Claude's marketplace plugin for Temporal. Getting started on Temporal Cloud belongs to `temporal-cloud-setup`, and building with a Temporal SDK belongs to `temporal-developer`. Administering a running Temporal Cloud or self-hosted Temporal Server environment falls to `temporal-ops`, while Workers on serverless compute are the job of `temporal-serverless`. Together these make up the contents of the plugin named Temporal.